**What kinds of animation does Anthropic's Slack GIF skill actually cover?**

The slack-gif-creator skill, found in Anthropic's anthropics/skills GitHub repository, describes eight animation concepts for Slack GIFs: shake/vibrate, pulse/heartbeat, bounce, spin/rotate, fade in/out, slide, zoom, and explode/particle burst. Each concept comes as a short set of techniques, such as which math function or easing curve to use, and Claude writes the animation logic itself with PIL drawing primitives. The skill also encourages mixing the concepts in one GIF. Its own examples of combinations are bouncing with rotating and pulsing with sliding, alongside a general instruction to be creative and use PIL's full capabilities.